The model-update skill in Anthropic's anthropics/financial-services repository asks Claude to follow three analytical habits when revising a financial model. After updating, Claude is to check consensus and see how the revised estimates compare to the Street, meaning other analysts' estimates. If the quarter was noisy, it is to separate signal from noise in its estimate changes. It is also told to track the estimate revision history, because that history shows analytical progression.